A game studio's dialogue tool reaches Claude through Amazon Bedrock and is weighing a move from Claude Opus 5.5 to Claude Opus 5.6. Its retry code resends refused requests to another model with a token that avoids a second cache-write charge, and the team wants to keep that saving.

This is fallback credit, a beta Messages API feature, and Bedrock has two separate model lists for it. On Amazon Bedrock it covers Claude Fable 5.1, Claude Mythos 5.1, Claude Fable 5, Claude Opus 5.5, Claude Opus 5, and Claude Sonnet 5.5. On Amazon Bedrock (bedrock-runtime) it covers Claude Fable 5.2, Claude Opus 5.6, and Claude Sonnet 5.6.

Opus 5.5 therefore appears on the first list and Opus 5.6 on the bedrock-runtime one, so the studio has to check platform and model together. Both accept the `fallback-credit-2026-07-01` beta header.